**Q: We deploy with Argo CD in one cluster and `kubectl apply` in another. How do we stop the old Claude Enterprise MCP tunnel marked "This is a beta tunnel"?**

On Argo CD, turn off automated sync first. In both clusters, scale down and wait for the pods, leaving out `helm uninstall`:

```bash
kubectl -n mcp-tunnel scale deployment/mcp-tunnel --replicas=0
kubectl -n mcp-tunnel wait --for=delete pod --timeout=330s \
  -l app.kubernetes.io/instance=mcp-tunnel,app.kubernetes.io/component=gateway
```

When the pods are gone, finish the removal:

- **Argo CD:** Delete this install's Application.
- **`kubectl apply`:** Delete the resources in this install's manifests from the cluster.

Use each old install's own name, `mcp-tunnel` by default, because `mcp-tunnel-3` is the replacement. Do this step after members have moved to the new connectors and the old connectors are removed.